**Checking length, words, syntax and readability with code**

Some questions about a model's output can be answered by a program. How long is it? Is a given word present or absent? Is the JSON, Python or regex syntactically valid? How does it rate for readability? In prompt evaluation, logic written to answer such questions is called a code grader. The Claude with Amazon Bedrock course on Claude Academy allows any programmatic check in this role, provided only that it yields a measurable signal when run.